Metered connectors, in Anthropic's small-business plugin, are meant to "say the price before spending." A lead-data connector (Apollo and Clay are the two listed in that category) charges credits for each enriched row. The connector-neutrality rule therefore tells any skill that uses one to name the row count and ask once per run before enriching. The file classes this step as an approval gate, not a ranking of vendors.